Startups and growth-stage companies often put 15-25% of revenue into marketing, above the industry benchmark of 5-15%. Within that benchmark, businesses selling to other businesses (B2B) typically spend 5-10%, while those selling to consumers (B2C) spend 10-15%. These ranges come from the Percentage of Revenue Method, one of the budget allocation approaches in the campaign-plan skill of the marketing plugin in Anthropic's anthropics/knowledge-work-plugins repository.